A connector's authorization server may receive a `POST /token` request from Claude that carries the jwt-bearer grant and a signed JWT assertion, on behalf of a user who is already signed in to Claude. If the assertion is valid, the server answers with an `access_token`, which Claude attaches as a Bearer token to the tool calls it makes to the MCP server. This sequence is the token exchange of Enterprise Managed Auth (auto-connect), a Claude Team and Enterprise plan feature.